**Q: Where does the Zoom plugin for Claude keep its lookup of which OAuth scope goes with which Zoom API call? And is that list Zoom's own or something the plugin authors made up?**

The lookup is the file `partner-built/zoom-plugin/skills/oauth/references/granular-scopes.md` in the GitHub repository anthropics/knowledge-work-plugins. Titled "Granular OAuth Scopes", it is a set of two-column tables that pair each Zoom API endpoint with the granular scope or scopes listed for it. One row, for instance, matches "Create a monitoring group" in Zoom Phone with `phone:write:monitoring_group:admin`.

On provenance, the file names Zoom's own developer documentation as its origin: developers.zoom.us/docs/integrations/oauth-scopes-granular/. The Zoom plugin itself is a Claude plugin for planning, building and debugging Zoom integrations.